Tomás streams Claude's responses into a report generator, where Claude calls a tool and the tool's arguments arrive piece by piece. While profiling, he wonders when his SDK turns those half-finished arguments into objects, and whether that behavior changed between versions.

It did change in the AWS SDK package of Anthropic's TypeScript SDK repository (anthropic-sdk-typescript). Version 0.5.0, released on 2026-06-18, made streaming lazily parse partial tool JSON input. Partial tool JSON input is the incomplete JSON for a tool call that has arrived so far in a stream, and lazy parsing means that the work is deferred until it is needed.

Tomás should check his installed version. On 0.4.0 or earlier, upgrading to 0.5.0 or later brings in the lazy parsing.